**Budget memo: how a Claude model upgrade changes prompt caching costs**

A service that reuses long prompt prefixes pays for cache hits, meaning tokens read from an already cached prefix. This memo prices 200 million cache-hit tokens (200 MTok) per month across generations in three Claude model families. All rates are per MTok.

| Model | Base input | 5-minute write | 1-hour write | Hit | Output | 200 MTok of hits |
| --- | --- | --- | --- | --- | --- | --- |
| Fable 5, Mythos 5 | $10 | $12.50 | $20 | $1 | $50 | $200 |
| Fable 5.1, Mythos 5.1 | $10 | $12.50 | $20 | $0.25 | $50 | $50 |
| Fable 5.2, Mythos 5.2 | $8 | $10 | $16 | $0.20 | $40 | $40 |
| Opus 5, 4.8, 4.7, 4.6, 4.5 | $5 | $6.25 | $10 | $0.50 | $25 | $100 |
| Opus 5.6, 5.5 | $4 | $5 | $8 | $0.20 | $20 | $40 |
| Sonnet 4.6 | $3 | $3.75 | $6 | $0.30 | $15 | $60 |
| Sonnet 5 | $2 | $2.50 | $4 | $0.20 | $10 | $40 |
| Sonnet 5.6, 5.5 | $2 | $2.50 | $4 | $0.10 | $10 | $20 |

Two upgrades alter only the hit column. Moving from Claude Fable 5 to Fable 5.1 cuts the hit price to a quarter, and moving from Claude Sonnet 5 to Sonnet 5.5 or 5.6 halves it. A forecast built on base input prices alone would miss both savings.

The cause is the hit multiplier, which varies by model: 0.025x of base input on Fable and Mythos 5.2 and 5.1, 0.05x on Opus and Sonnet 5.6 and 5.5, and the standard 0.1x on every other model. Claude Mythos 5.2, 5.1 and 5 have limited availability, so confirm access before planning around those rows.